**Reviewer's questions: which citations in a gap analysis get checked first?**

The answers below describe the reg-gap-analysis skill of the privacy-legal plugin in Anthropic's claude-for-legal repository, which compares a regulation with a team's privacy practice and tags each citation by origin.

**Why are there three tags for citations from model knowledge?** One blanket "verify" label would hide where the real checking lies. In the skill's words, "a reader who verifies everything verifies nothing." It therefore uses `[settled]`, `[verify]` and `[verify-pinpoint]`, and forbids stripping or collapsing them.

**Which tier is riskiest?** That is `[verify-pinpoint]`, used for subsection letters, volume/page numbers, paragraph numbers and regulatory subpart references. These carry the highest fabrication risk and always need checking against a primary source.

**What falls under `[verify]`?** It covers citations that are real but need confirming: effective dates, thresholds, case holdings, agency guidance, specific implementing regulations and newly enacted state statutes.

**Can `[settled]` items be skipped?** No. References like FTC Act § 5, GDPR Art. 33 and CCPA § 1798.100 are well known and unlikely to have changed, so they rank lower, but they should still be verified before filing.

**How does a web result get in when research coverage is thin?** Claude is told to state how many results the tool returned and offer four options: broaden the query, try another research tool, search the web, or flag as unverified and stop. Web results are tagged `[web search — verify]` and should be checked against the issuing authority before reliance.

**Where should checking happen?** The closing note, which warns that the AI-generated citations are unverified and sometimes fabricated or misquoted, names Westlaw, the firm's research platform or the issuing authority's website, with `verify` tags first.